**Design note: labeling requests in a Claude message batch**

**Context.** A script has a list of questions for `claude-sonnet-5-5` and does not need the answers at once. It uses the Message Batches API, which takes large volumes of Messages requests, works through them asynchronously, and reduces the cost by 50%. The design follows the Claude Cookbook's batch processing tutorial (October 8, 2024) for the Anthropic Python SDK, including its beta calls.

**Request shape.** Each entry in the batch is a dictionary with two parts. The `params` object contains the Messages parameters, here `model`, `max_tokens` and `messages`. The `custom_id` string sits beside `params`, not inside it, and names the request.

**Generating labels.** A list comprehension over `enumerate(questions)` supplies an index for each question, and that index makes every label distinct:

```python
batch_requests = [
    {
        "custom_id": f"question-{i}",
        "params": {
            "model": "claude-sonnet-5-5",
            "max_tokens": 1024,
            "messages": [{"role": "user", "content": question}],
        },
    }
    for i, question in enumerate(questions)
]
```

Four questions produce the labels `question-0` through `question-3`.

**Using labels.** Once the batch has ended, each result returns its label as `result.custom_id`. In this loop, `client` is an `anthropic.Anthropic()` instance and `batch_id` identifies the submitted batch:

```python
for result in client.beta.messages.batches.results(batch_id):
    print(f"Result for {result.custom_id}:")
    print(f"Status: {result.result.type}")
```

A result labeled `question-2` therefore belongs to `questions[2]`, the third item in the input list. Because the label encodes a position, the script keeps the `questions` list unchanged until it has read the results.